The YAML frontmatter of the reorder-policy skill, part of Anthropic's StockPilot inventory-agent workshop in `anthropics/cwc-workshops`, has two fields. The `name` field identifies the skill. The `description` field states what the skill covers and also names the kinds of task that should cause it to be loaded.

```yaml
---
name: reorder-policy
description: How to decide whether and how much to reorder a SKU. Load this whenever a task involves reorder recommendations, purchase orders, or "should we restock" questions.
---
```

A SKU is a stock-keeping unit, the identifier for one product that the retailer stocks.